An uncapped session in Claude Managed Agents (beta) stays uncapped for good. That is true whether it was created without a spending cap or had its cap removed later, because a cap can never be added after creation and removal goes one way only. A developer who merely needs more room can raise the existing cap instead of discarding it. The field is `budget`: supply it when creating the session, and send `null` for it in UpdateSession (`POST /v1/sessions/{session_id}`) only when the cap should go permanently.